Halfway through a long refactor in the terminal, Dawit decides he would rather carry on in a desktop application. His plan is to open a fresh chat there and paste in a summary of everything he and Claude have covered, hoping he leaves nothing out.

Claude Code's `/desktop` command saves him the retelling, because it continues the current session in the Claude Code Desktop app. He types it at the start of a message:

```
/desktop
```

The alias `/app` does the same thing. The command does not work in every setup: it has requirements covering supported platforms, supported sign-ins, and the minimum versions for those. If the handoff is unavailable, his platform, sign-in method, and Claude Code version are what to check.